# Which Claude Code agent proxy activity answers your question?

The Compliance API lists a tenant's activities at `GET /v1/compliance/activities`, and the `activity_types[]` query parameter narrows the list by type. Pick the type that matches what you want to know.

**"Was a new bundle of access policy defined?"** Look for `ccr_agent_proxy_profile_created`. Agent proxy profiles are named, reusable policy bundles that administrators bind to parts of the organization. The activity gives the `profile_id` (such as "capp_01HX..."), the creation-time `display_name`, and the `slug`, which is URL-safe and unique within the organization.

**"Where was that policy applied to Claude Code sessions?"** Use `ccr_agent_proxy_profile_bound`. It is recorded when a profile is bound to a scope, which applies the profile's policy to sessions there. `profile_id` and `scope_id` name the two sides, and `scope_kind` says whether the scope is an "organization", "environment", "account", or "agent".

**"Did someone add a server that outbound requests can be sent to instead?"** Check `ccr_agent_proxy_destination_created`. A destination is a server that a rule can use for a session's allowed outbound requests, in place of the host named in each request. The activity carries the new `destination_id` (such as "apd_01HX...") and the `profile_id` of the profile it belongs to.

**"Was the network activity export for a certain hour accessed?"** That is `ccr_agent_proxy_network_events_listed`. Its optional `hour` field holds the exported UTC hour in date-time format, and `failed` is true if the export request did not complete successfully.

A page of results can hold fewer than `limit` activities while `has_more` is `true`, so continue paging until `has_more` is `false`.